**Extra usage status and oversized pastes in 0.3.295**

A host that shows a usage-limit warning may also want to know if extra usage is switched on for the account. Release 0.3.295 of the TypeScript Claude Agent SDK supplied that answer in `SDKRateLimitInfo`, under the name `overageEnabled`. Separately, the release started ignoring pasted material on a user message once its entries and blocks together exceeded 1,000; the field concerned is `pasted_content`.